Yesenia, a help-desk analyst at a credit union, gets a ticket from a loan officer. IT announced that a spending note would now show above the message box, but his app, open since morning, shows nothing new.

That note is the status line in Claude Desktop on third-party (3P), which requires version 4.4212.0 or later and the `sessionStatusLine` key, set to the path of a program the organization installs. After the key is set, the app needs a restart. Yesenia tells him to quit and reopen Claude Desktop. Then he either opens an existing session, or starts a new one and sends a message. The line appears above the message box at that point. She adds these steps to her team's ticket template for the rollout.